Ravi is writing a debugging view for his agent's web fetches. One result includes a small record with a name, no version and a flag set to false, and he wants accurate tooltips for each part.

That record is `artifactRead` in `WebFetchOutput`, the `WebFetch` tool's result in the TypeScript Agent SDK. Claude Code adds it only when Claude fetched an artifact the session can publish to.

```typescript
artifactRead?: {
  slug: string;
  ver?: string;
  seeded?: false;
};
```

`slug` names the artifact. `ver` is the version that the read put on record, and it is absent when the read recorded none. `seeded: false` marks a read whose full source didn't reach Claude; the type allows no `true` value, and the `seeded` field requires Agent SDK v0.3.239 or later. Ravi can display these values, though his code doesn't need to act on them.